The value `"all"` is the string form of `keep` in the Claude API's `clear_thinking_20251015` strategy. It replaces the whole `thinking_turns` object instead of going inside one. With it, every thinking block from earlier assistant turns is retained, which maximizes prompt cache hits. Context editing is in beta, so this Python request passes the beta name in `betas`:

```python
response = client.beta.messages.create(
    model="claude-opus-5-6",
    max_tokens=16000,
    messages=[{"role": "user", "content": "Hello"}],
    betas=["context-management-2025-06-27"],
    context_management={
        "edits": [
            {
                "type": "clear_thinking_20251015",
                "keep": "all",
            }
        ]
    },
)
```